# How to prepare the memory_distill `work_request.md` template

The prompt template `managed_agents/example_data/memory_distill/prompts/work_request.md` lives in Anthropic's claude-cookbooks repository on GitHub. It is an example for Claude Managed Agents, Anthropic's hosted agent runtime, and it requests memory distillation: an agent is asked to "dream" over transcript files and distill their content into a memory directory. Preparing it means knowing which parts take a value and which instructions are already written in.

## Supply four values

1. Replace `{mem_dir}` with the memory directory that should receive the distilled material.
2. Replace `{input_paths}` with the transcript files. This placeholder sits between tags:

```
<inputs>
{input_paths}
</inputs>
```

3. Replace `{analyzer_name}` with the name of the first predefined agent, the analyzer.
4. Replace `{organizer_name}` with the name of the second predefined agent, the organizer.

Both agent names appear inside double quotation marks in the template, as `"{analyzer_name}"` and `"{organizer_name}"`.

## Know what is already fixed

No placeholder controls how the work is run, because the template states those rules in plain text. The agent is told to carry out the distillation as one workflow run and then to report back, in the words "Run this as one workflow run and tell me what happened." Pacing is fixed text as well:

```
Work through the transcripts in groups of about 20, finishing each group before you start the next.
```

A long list in `{input_paths}` is therefore meant to be handled in sequential batches of around 20 transcripts, each one completed before the following batch begins. Since the number 20 is part of the sentence and not a placeholder, a different group size would require editing that line.